How much control you want decides which SDK helper (Python, TypeScript or Go) serves a self-hosted Claude Managed Agents environment (beta). With work already claimed and only tools left to run for one session, pass its ID and a tool list to `client.beta.sessions.events.tool_runner()`, which is `client.beta.sessions.events.toolRunner()` in TypeScript and `client.Beta.Sessions.Events.NewToolRunner()` in Go. To receive each claimed session and choose its handling yourself, such as starting a sandbox for it, use `work.poller()`, written `new WorkPoller()` in TypeScript and `environments.NewWorkPoller()` in Go. Most projects want polling, setup and tool runs handled together, which is the role of `EnvironmentWorker`.